**When a Claude API request gets refused, can my Ruby code find out why, or do I have to parse the reply text?**

Structured data is available, so parsing isn't needed. In the Anthropic Ruby SDK, a refused request comes back with `stop_reason` equal to the symbol `:refusal`, and the response then includes `stop_details`, an object with a `category` and an `explanation`.

```ruby
if message.stop_reason == :refusal && message.stop_details
  puts "Category: #{message.stop_details.category}"
  puts "Explanation: #{message.stop_details.explanation}"
end
```

Compare against the symbol `:refusal`, since the string `"refusal"` is a different value in Ruby. The second half of the condition confirms that `stop_details` is present before the code reads its two fields.